Does the choice of platform decide whether Claude can use packaged instructions and resources? On the Claude API the capability is stable, and the same holds for Claude Platform on AWS and for Claude Models on Google Cloud (Anthropic managed). Microsoft Foundry is stable too, but solely for deployments hosted on Anthropic, and it lacks the skill version download endpoint. The feature with this platform coverage is Agent Skills.